**Switching from a fallback list to `"default"`: change the beta too**

Replacing an explicit list such as `fallbacks=[{"model": "claude-opus-4-8"}]` with the scalar `fallbacks: "default"` may take two edits in a Claude API request. The parameter, a beta feature that re-runs refused requests on a fallback model, is tied to a dated beta value. If the code currently sends `server-side-fallback-2026-06-01`, that value has to go, because it handles only arrays. The scalar form needs `server-side-fallback-2026-07-01` in its place.